**WebFetch connection timeout in Claude Code 2.1.359**

WebFetch, the Claude Code tool that fetches web pages, got a shorter connection limit in version 2.1.359, released on January 5, 2027. When a site doesn't accept a connection, WebFetch in that release gave up after 10 seconds, where earlier versions could wait up to 30. The 10-second limit is not fixed: setting the environment variable `CLAUDE_CODE_WEBFETCH_SILENCE_MS` replaces it.